**Security effect of `max_jwt_lifetime_seconds`**

`max_jwt_lifetime_seconds` on an Anthropic federation issuer determines the longest Microsoft Entra token lifetime accepted in exchange for a Claude API access token. Raising it has a cost: a leaked Entra token remains exchangeable for a longer time. The response to a leak is to disable the federation rule, the record that matches the token's claims to a service account. A tight match on `oid`, the claim holding the managed identity's object ID, restricts which identities are able to exchange a token.